**Q: I'm writing middleware for anthropic-sdk-go that rewrites the request body. Is swapping `req.Body` enough?**

No. The review rules in the repository's `REVIEW.md` report as Important any middleware that replaces `req.Body` without also setting `GetBody` and `ContentLength`. Each has its own failure. Without `GetBody`, later middleware and `net/http` can't resend the body on a retry or redirect. A stale `ContentLength` makes `net/http` fail the request. Responses have a matching rule in the Anthropic SDK for Go: middleware that reads a whole `res.Body` up front is flagged unless it closes that body and puts back a readable copy.